Managed Agents and the Messages API treat compaction, the summarizing of older conversation context, in different ways. In Managed Agents it is always on, and it compacts the session's conversation history to fit the context window. In the Messages API, threshold compaction is a beta feature that has to be enabled by adding a `compact_20260112` edit to `context_management.edits`, after which it starts at 150,000 input tokens by default.